The output of the `dpa-review` skill (privacy-legal plugin, Anthropic's claude-for-legal repository) is a review memo on a Data Processing Agreement (DPA). It opens with the work-product header from the `## Outputs` section of `~/.claude/plugins/config/claude-for-legal/privacy-legal/CLAUDE.md`, which differs by user role. The memo states the direction (processor or controller), the review date, and whether the DPA is attached to an MSA or standalone. Next come a two-sentence bottom line with 🟢🟡🟠🔴 issue counts, a term-by-term section, privacy policy consistency, consolidated recommended redlines, and an "If they won't move" section.